`anthropic-workspace-id` is the header that names a workspace when a Claude API key isn't scoped to just one. The beta Anthropic Rust SDK can attach it as a default header while building the client:

```rust
let client = anthropic::ClientBuilder::from_env()
    .default_header("anthropic-workspace-id", id)
    .build()?;
```

The Admin API refuses this header. The per-request alternative is to call `.workspace_id("wrkspc_...")` on each request's params.